**`builtinBrowserEnabled` with a bootstrap server**

`builtinBrowserEnabled`, the key that turns on the built-in browser in Claude Desktop on third-party (3P), has a placement rule for devices that get their configuration from a bootstrap server. The key must be set to `true` in the configuration that the server returns. If the value is set only on the device, the browser stays off. Once the server's configuration carries the key, Claude Desktop needs a restart before the browser turns on.